**Q: Surely reading the IP allowlist is exempt from the allowlist? My call to `GET /v1/organizations/ip_allowlist` fails with 403 and `ip_not_in_allowed_range`.**

It isn't exempt. While your organization's IP allowlist is enforced and contains at least one range, the Claude API's Get IP Allowlist endpoint (in beta) returns `403` to a request sent from an address outside that list.

The code you're seeing, `ip_not_in_allowed_range`, appears in `error.details.error_code` with HTTP status 403. It means enforcement is on and your request arrived either from an address the list doesn't cover or from an unknown address. Send the request from an address inside one of the allowed ranges.